Tracking live background work by adding a task on `task_started` and removing it on `task_notification` leaves the list wrong if one of those events is missed. The Claude Agent SDK for TypeScript offers an approach that corrects itself: take the full live set from Claude Code and discard whatever was cached before. Any gap is then repaired the next time membership changes. The full set is delivered in the `tasks` array of the `background_tasks_changed` system message, available with Claude Code v2.1.203 or later.